**Claude hit `max_tokens` in the middle of a tool call. Zod will reject the cut-off input, right?**

Don't rely on that: a truncated tool input can still satisfy the Zod schema in the Claude TypeScript SDK's beta tool runner. Detect the cut-off from `stop_reason` instead. When a turn has a `tool_use` block and ended with anything besides `tool_use` or `pause_turn`, stop before the runner executes the tool:

```typescript
class TruncatedToolInput extends Error {}

// inside the loop over the runner
const message = await messageStream.finalMessage();
const hasToolUse = message.content.some((b) => b.type === "tool_use");
if (hasToolUse && message.stop_reason !== "tool_use" && message.stop_reason !== "pause_turn") {
  throw new TruncatedToolInput(`tool input cut off by ${message.stop_reason}`);
}
```

If a catch block retries failed turns, have it rethrow `TruncatedToolInput` so that this error isn't retried.